**Claude Home Screen widgets: iOS and Android compared**

Anthropic announced on December 14, 2026 that Claude can build custom Home Screen widgets on request, on both Apple and Android devices. The launch conditions were the same for each: the feature was in beta, it was available on Pro, Max, and Ultra plans, and users had to update the Claude app and then ask Claude to make a Home Screen widget.

| | iOS | Android |
|---|---|---|
| Devices named | iPhone, iPad | Android |
| Minimum system version | iOS 26.4 | Android 12 |
| Help Center article | Yes | Yes |

**Extra interactions on Android.** Anthropic listed three additional abilities for Android widgets. A user can scroll through lists, type directly into a widget, and match the widget to the wallpaper. The announcement's store orders widget ran on Android and showed the first two: the list of orders scrolled, and then the typed question "What sold best today" received an answer inside the widget.

**Adding a widget on iPhone.** The iPhone procedure starts from the Home Screen. The user touches and holds it, then taps Edit > Add Widget > Claude. Next the user swipes to Widgets and taps Add Widget. The last step is to tap Choose and select the widget that Claude built.

For more information on either platform, Anthropic points users to the Help Center articles for iOS and Android.